The variance-analysis skill in Anthropic's finance plugin opens with a notice about its limits. It says the skill assists with variance analysis workflows but does not provide financial advice. It also says that all analyses should be reviewed by qualified financial professionals before use in reporting. The notice sits at the top of the skill, which is kept in the anthropics/knowledge-work-plugins repository on GitHub, ahead of its decomposition techniques and materiality thresholds.